Before his first coffee, Thomas, a real estate agent, wants to know which houses he is showing today and which follow-ups he has let slip. Both live in Omnicasa, the real estate CRM he works in.

The Omnicasa plugin for Claude has a skill for this moment, named `daily-briefing`. It provides an Omnicasa daily briefing for a real estate agent in two parts. The first is the agenda, grouped by property visit, which matches his question about showings. The second is the tasks that are due or overdue, which covers his follow-ups.

The skill is meant for when a user asks what's on today or tomorrow, or wants a morning overview. With the plugin added to Claude and his Omnicasa account signed in, Thomas can ask "What's on today?" in the morning, or ask about tomorrow before he leaves the office.